In a form-builder app, users add fields while chatting, so the input schema of the app's `save_record` tool goes stale. The developer's workaround is to mint names like `save_record_v2` each time the form changes.

Claude Platform's Messages API lets the name stay fixed. With the `inline-tools-2026-09-15` beta header, on models such as `claude-opus-5-6`, append a system message with a different definition under the same name:

```json
{
  "role": "system",
  "content": [{
    "type": "tool_addition",
    "tool": {
      "type": "tool_definition",
      "definition": {
        "name": "save_record",
        "description": "Save a form record.",
        "input_schema": {
          "type": "object",
          "properties": { "title": { "type": "string" }, "due": { "type": "string" } },
          "required": ["title"]
        }
      }
    }
  }]
}
```

The new definition replaces the earlier one from that position in the conversation onward. Moving a server tool to a newer version works the same way: send the newer definition under the existing name.